A journalist is assembling a timeline of AI product launches and has two entries from Anthropic with uncertain dates: a mid-2024 model and a feature that colleagues remember arriving around the same time. Her notes list them a week apart, and she suspects an error. The two belong on one line. The model Claude 3.5 Sonnet and the Artifacts feature both became available on June 20, 2024.

That date appears in the evaluation output of the Claude Cookbook's retrieval augmented generation guide, published July 2, 2024, where a reference answer and a generated answer agreed on it. She can merge the entries and write that June 20, 2024 was the day Artifacts and Claude 3.5 Sonnet became available.